# Review: a draft environment for a Claude Tag channel

An Owner drafted an environment for a payments channel in Claude Tag, which is Claude in Slack. An environment adds a setup script, environment variables and a network access level to the sandbox where channel sessions run. The proposed variables were:

```
DEPLOY_TARGET=staging
NEW_CHECKOUT_FLAG=on
MONITORING_API_KEY=abc123-example
```

The draft setup script installed a database client and then the dependencies of the team's checkout repository.

**Lines 1 and 2: approved.** A deployment target and a feature flag are values that each session ought to see, and the format is right: `KEY=value`, one pair to a line.

**Line 3: must be removed.** An API key doesn't belong in a variable under any circumstances. Any session using this environment would read it, and Claude can print it. Move the key into a connector, where it is stored outside the sandbox and attached at the network layer to requests that match. If that connector is added to a bundle, it travels with the bundle, and admins pick which channels' sessions get to use the key.

**Database client in the setup script: approved.** The script is Bash, and its installs land on disk before Claude starts working.

**Repository dependencies in the setup script: move them.** Setup for a single repository goes in that repository's `CLAUDE.md`. The people who maintain the code then keep the instructions current, and Claude reads them when it begins work there.

The revised variables:

```
DEPLOY_TARGET=staging
NEW_CHECKOUT_FLAG=on
```